An astronomy student maintains a small plotting library that anyone can browse on GitHub. She fixed an axis bug and expected Claude to commit it and open the pull request, but it declined because the project is open to everyone.

Claude Code's `/ship` command opens pull requests, and it looks at the repository before it commits. For a public repository, it can print one of two messages:

- `For a public repository /ship doesn't commit anything for you`
- `from this window /ship doesn't push to a public one`

In either case she commits the work herself, on a branch other than the default branch. If she is working in VS Code or the Desktop app, she also switches to a terminal session. Then she runs `/ship` again with the same arguments as before.